**Anticipating struggle**

Anticipating struggle is a commitment within the Pedagogy (P) criteria of the rubrics in Anthropic's k12-teacher-skills repository. The criteria require attention to "points of difficulty": the patterns, why they arise, and teacher moves for each. This goes further than only naming "misconceptions," a word that the evals README says implies incorrect beliefs. Generic "some students may struggle" language fails.